**Q: I'm iterating on a skill for Claude Code and I keep quitting and relaunching after every edit. Is that actually necessary?**

It hasn't been necessary since Claude Code 2.1.0, which added automatic skill hot-reload. Skills created or modified in `~/.claude/skills` or `.claude/skills` became immediately available without restarting the session. That release also made skills from `/skills/` directories visible in the slash command menu by default. To keep a particular skill out of that menu, opt out with this line in the skill's frontmatter:

```yaml
user-invocable: false
```